A Python service that prints an identifier for each Claude API call has three names to know in the Anthropic SDK. Headers other than the request ID come from `with_raw_response`. An SDK error raised for an error response carries the ID in `request_id`. A successful response object carries it in `_request_id`, as here:

```python
client = anthropic.Anthropic()

message = client.messages.create(
    model="claude-sonnet-5",
    max_tokens=1024,
    messages=[{"role": "user", "content": "Hello, Claude"}],
)
print(f"Request ID: {message._request_id}")
```